A `.env` file is offered as an alternative to `export` commands in the documentation template for stdio Model Context Protocol (MCP) servers, found in the plugin-dev toolkit's mcp-integration authentication reference for Claude Code plugins. The template's sample file reads:

```
DATABASE_URL=postgresql://localhost:5432/mydb
DB_USER=myuser
DB_PASSWORD=mypassword
```

The file should be added to `.gitignore`, and it is loaded with `source .env` or `export $(cat .env | xargs)`.